# Launch Review: Public Statements in a Children's Storytelling Product

**Product under review:** a chat-style storytelling companion for children, built on Anthropic's API. Children talk to it directly, so Anthropic's guidelines for organizations serving minors apply. This review covers what the product and its maker tell the public.

**Finding 1: The companion never says that it is AI. Blocking.**
The character has a name and a friendly voice, and nothing in the product tells a child that no person is writing the replies. Organizations serving minors must disclose to users that they are interacting with an AI system rather than a human. Disclosure is one of the guidelines' requirements, and it is stated with "must." Add a disclosure before release.

**Finding 2: The website is silent on regulatory compliance. Fix before launch.**
The team reports that it complies with the child safety and data privacy regulations that apply to the product, but that fact appears only in internal notes. An organization serving minors should state its compliance clearly on its website or in similar public-facing documentation. Publish the statement where anyone can find it.

**Why these findings matter for the account.**
Anthropic audits organizations periodically for compliance with these safeguards. An organization that has a high violation rate and has not implemented the safety recommendations may be asked by Anthropic to implement them. Suspension or termination of the account may follow if the organization does not act on that request, and it may also follow if the violation rate stays high.

**Outcome:** return for a second review once the AI disclosure is in the product and the compliance statement is public.